**Q: In auto mode, Claude Code didn't auto-approve a link to a public diagram renderer. It's only a URL, so why would that count as anything?**

The URL carries the content. Some links pack the diagram's content into the address of a public diagram renderer, and Claude Code 2.1.261 (September 4, 2026) changed auto mode to treat such a link as an upload to that site. From that release, the link was no longer auto-approved.

One exception applies: the restriction holds unless you asked for it. If you want a diagram produced through a public renderer, say so in your request. When Claude reaches for such a link without your asking, auto mode doesn't approve it automatically.